Someone who uses Claude through Amazon Bedrock and wants to learn, one step at a time, how to engineer optimal prompts has a course from Anthropic written for that purpose. The course aims at a comprehensive understanding of prompting Claude with Bedrock. It lives on GitHub in anthropics/courses, under the folder `prompt_engineering_interactive_tutorial/AmazonBedrock`, and its title is Anthropic's Prompt Engineering Interactive Tutorial - Bedrock Edition.